**Decision guide: which Claude HIPAA configuration covers what**

A Claude Enterprise organization that has enabled HIPAA has one of three configurations: chat only, Claude Code and Cowork (local mode), or unified. "Local mode" means Claude Code in the terminal and the Code tab of Claude Desktop, and Cowork in Claude Desktop. In the table, "Covered" means the Business Associate Agreement (BAA) with Anthropic covers the feature once it is on, subject to the coverage conditions.

| Feature | Chat only | Claude Code and Cowork (local mode) | Unified |
|---|---|---|---|
| Chat | Covered | Covered | Covered |
| Claude Code (local mode) | Not covered, unless the organization has zero data retention (ZDR) for Claude Code | Covered | Covered |
| Cowork (local mode) | Not covered | Covered | Covered |
| Unified Claude (chat and Cowork combined) | Not available | Not available | Covered |
| Claude Code cloud sessions | Not covered | Not available | Covered |
| Scheduled tasks in the cloud | Not covered | Not available | Covered |
| Remote Control | Not covered | Not available | Covered |
| Cowork in the cloud | Not covered | Not available | Not available |

The cost of moving to the unified configuration depends on where the organization starts.

- **Chat only:** many settings turn off, and some features become unavailable.
- **Claude Code and Cowork (local mode):** this path changes least. Current coverage is kept, nothing usable today becomes unavailable, and up to four kinds of settings turn off, only if they are on. An Owner can restore them in Organization settings.
- **HIPAA not enabled:** every chat-only change applies, plus the limits that come with enabling HIPAA.
- **ZDR for Claude Code:** the account team first helps replace ZDR, and then the chat-only changes apply.